Some uploads matter only for a short while, such as meeting notes that Claude will be asked about over the next few hours. The Claude Files API can mark such a file as temporary when it is uploaded. Once its time runs out, later messages pointing to it fail, although expiry does not guarantee that the stored data is deleted. In the Anthropic PHP SDK (0.43.0 or later, no beta header), the argument that does this is `expiresInSeconds`:

```php
use Anthropic\Core\FileParam;

$notes = $client->files->upload(
    file: FileParam::fromString($content, 'notes.txt', contentType: 'text/plain'),
    expiresInSeconds: 14400,
);
```